Adding a service account to a workspace with the Claude API means stating two things in the request body: which account joins, and what role it holds there. The account is identified by its tagged ID, a value such as `svac_01SDCCSbTxrXDpWc1phhtcfK`, sent as `service_account_id`. The role is sent as `workspace_role`. The workspace itself is not named in the body, because its ID goes in the path of Create Service Account Workspace Member, `POST /v1/organizations/workspaces/{workspace_id}/service_accounts`.